Which values may a status, gender or intent field hold, which fields must a FHIR R4 resource contain, and how is an error reported in an OperationOutcome body? Questions like these, along with resource structures and the LOINC, SNOMED, RxNorm and ICD-10 coding systems, make up the scope of one skill in Anthropic's Claude for Healthcare plugin. Its name is fhir-developer-skill, and it lives in the anthropics/healthcare GitHub repository.